Hana builds Django apps in PyCharm and rarely leaves her editor. She has a Claude Pro plan and wonders whether coding help inside PyCharm would need another purchase, and whether it would come with its own separate allowance.

Her plan already covers it. Pro, Max, and Ultra subscriptions include Claude Code, the coding tool that gives access to Claude models, in supported IDEs. Those include VS Code, Cursor and other forks of VS Code, and JetBrains IDEs such as IntelliJ and PyCharm. After installing the extension for her IDE, Hana logs in with the same Claude credentials she uses in the terminal.

The allowance is not separate. Work done in the IDE counts toward the usage limits that Claude and Claude Code share, so an afternoon in PyCharm draws on the same limits as her chats in the Claude app.